# Design note: how long to wait before resending an External Storage request

**Problem.** A provisioning tool calls the Admin API to register, activate, and attach External Storage, the customer-owned bucket used by Enterprise Frontier Safeguards (EFS, beta). A single fixed delay doesn't suit it, since each failure has a different wait.

| Situation | Wait | Then |
| --- | --- | --- |
| 503, `authorization_check_unavailable` | The seconds in `Retry-After` | Send the same request |
| 503, no `error.details.error_code` | A few minutes | Retry; report repeats to the Anthropic account team |
| Google Cloud Storage activate, 400 `storage_verification_failed`, setup applied again | 10 minutes | Resend |
| 400, `grant_required`, just after an approval | A short while | Resend; escalate if it continues |

**The two 503s differ.** The coded one says Anthropic's approval couldn't be checked and nothing changed. The uncoded one says Anthropic couldn't run its bucket check; activate returns it for either provider, and attach does for Amazon S3.

**Google Cloud Storage.** The wait follows the fix: act on every `message` in `error.details.failed_checks` first. If one says to create new External Storage, the tool activates that new one.

**`grant_required`.** Waiting helps only when a new approval is still reaching the API. Otherwise the approval, which Anthropic grants per organization or for chosen workspaces, doesn't cover this workspace, and nothing changed. Check that an Organization Admin has accepted the EFS and Enterprise Data Controls terms, then ask the account team. At register and activate, both approval codes refer to the organization.

**No wait helps.** A 400 from activate with no `error.details.error_code` means Anthropic refused a value: AWS account ID, bucket name, or region for Amazon S3, and region, project number, or bucket name for Google Cloud Storage. The tool stops and shows the `message`, which says what to do.